**Q: I run self-hosted Claude Managed Agents with Docker Compose and never capped the container's memory. Doesn't that give me the biggest possible event read limit?**

It gives you a smaller one than a 6 GiB cap would. The `cma-server` container has no memory limit by default, and that yields an event read limit of 512 MiB. This limit is the most bytes of one thread's events the server reads into memory, and a turn that reads a larger thread ends the session.

To raise it, give the `cma-server` service in `docker-compose.yml` a memory limit of 6 GiB or more. Once sessions are idle and their sandboxes have stopped, recreate the container from a terminal with no `ANTHROPIC_`, `CMA_`, `SSL_CERT_` or proxy variables set, using the `COMPOSE_FILE` value or `-f` options that started the stack:

```bash
docker compose up -d --force-recreate cma-server
```

Then confirm that `docker compose ps cma-server` shows `healthy`.